**Q: How do beta headers work on the Claude Tag Slack workspace resource, and what do I do if one of mine stops being accepted?**

The `anthropic_beta_claude_tag_slack_workspace` resource in the Anthropic Terraform provider has an optional `betas` argument, a List of String. Its values are sent in the `anthropic-beta` header in addition to two other things: `experimental-claude-tag-2026-10-21`, which is always sent, and the provider's own `betas`. You do not need to list `experimental-claude-tag-2026-10-21` yourself.

Changing only this list updates the resource in place. If the API stops accepting one of the values, correct the list and run:

```
terraform apply -refresh=false
```